**Offboarding a contractor: which keys stop on their own?**

*He has a Claude Code key and also used one of our old workspace keys. My assumption is that removing him cuts off both.*

Only one of them stops. In the Claude Code workspace, which Anthropic creates automatically to hold Claude Code's keys and usage, each key is bound to the member who created it. That key stops working when the member is removed.

Workspace keys on Claude Platform behave differently. They are legacy API keys without an owner, and they continue to work after a user is removed from the workspace. Removing the contractor therefore leaves the old workspace key working, so treat it as a separate item in your offboarding.